**Three tools a scientist takes away from one course**

Repeatedly explaining a research project to Claude ends once a workspace holds that knowledge. Keeping up with the literature can go to an agent that finds new papers in the field and delivers a weekly report. Whether a newly released model handles the scientist's work better is answered by a benchmark of five tasks. All three are built by learners in the Claude Academy course AI Fluency for Scientists, which is in beta.